**Claude's individual plans: Free, Pro, Max and Ultra**

Anthropic's pricing page for Claude groups its plans into two families. Individuals choose among Free, Pro, Max and Ultra, while organizations choose among Team, self-serve Enterprise and sales-assisted Enterprise. The listed prices exclude applicable tax, and Anthropic can change prices and plans at its discretion.

The Free plan provides chat on web, iOS, Android and Desktop, along with Artifacts, Claude Design, Claude Docs, Claude Sheets, Claude Slides and Claude Whiteboards. It also includes connectors, creating and editing files with code execution, desktop extensions, incognito chats, memory, skills, user preferences, voice mode and web search. Projects are capped at 5.

Ten features separate the paid individual plans from Free. Pro, Max and Ultra can all hand off and schedule tasks, and all three include Claude Data, Claude Code, Claude Duet (depending on billing country), Claude for Google Workspace (beta), Claude for Microsoft 365, Claude for Microsoft Outlook, Claude in Chrome, Claude Science and Research.

Usage is limited over two periods, every 5 hours and every week. Free is marked "Limited" for both. Pro is listed at 1x for both, and Max at 5x for both. Ultra has no 5-hour limit for verified accounts, but it keeps a weekly limit of 10x. How quickly a person reaches a limit depends on the model used, how long the chats are and how large the files are.